Comparing two frames weighing 0.351 kg and 0.418 kg, a mechanical designer wants the scores to reflect how big the difference really is. The Claude for Manufacturing plugin's trade-study-report skill uses ratio normalization as the default method for a measured criterion, because proportions survive it:

```
lower-is-better:  best ÷ value
higher-is-better: value ÷ best
```

Mass is lower-is-better, so the 0.351 kg frame scores 0.351 ÷ 0.351 and the heavier one scores 0.351 ÷ 0.418, keeping the gap in proportion. A higher-is-better criterion such as stiffness would divide each value by the best one. The skill tells Claude to name the method on the table. Another method is used only where the user asks for it, and Claude then says which one was applied.